**The array you send back differs from the one you received**

Comparing a stored assistant turn with the original Claude API response can reveal missing, shuffled, joined, or divided blocks. That matters on models with preserved thinking, where the `content` array must go back whole and in order. Unknown types gone or order changed points to a serializer. Blank-looking thinking blocks gone points to a filter that skips them. A text-less thinking block missing after streaming points to a custom stream parser, a loss that the SDK's stream helpers avoid.